Three capabilities cover many self-hosted Claude Managed Agents (beta) deployments: always-on polling, a sandbox for each session, and memory stores that sync with default settings. When those are all you need, and the agent uses no custom tools and you don't want webhook triggering, a command-line worker fits. Those two missing features mark its limit. That worker is the `ant` CLI worker.